**Q: Single-user Macs, non-admin users, Claude for Government. Claude Desktop updates keep asking for admin credentials. Fix?**

On a Mac that one person uses, deploy the `.pkg` of Claude Desktop 7.37095.0 or later, following the procedure "Update Claude Desktop on Macs with standard user accounts." That stops the macOS message **An update is ready to install. Claude is trying to add a new helper tool.** Updates then install without the message once the user has signed in to Claude for Government.

If the message comes back, deploy the `.pkg` again the same way. This fix is for Macs with one user; on a Mac that several people use, the `.pkg` doesn't stop the message for everyone.